**Modify Your Claude Code Desktop by MakeBox: a mod in the Claude marketplace**

Modify Your Claude Code Desktop by MakeBox is a plugin listed in the Claude marketplace. Its purpose is customization: it changes how Claude Code looks when Claude Code is used in the Claude desktop app. The plugin offers two routes to a new appearance. The first is a set of 39 themes with moving backgrounds. The second is a design that the person makes, using their own colors, logo, sound, buttons and links.

The marketplace listing classifies the plugin as a mod, and it explains the term in a single sentence: "This plugin is a mod: it loads its own code inside Claude Code." Someone who adds the plugin is therefore adding code that comes with the plugin and is loaded inside Claude Code itself.

Three details in the listing identify where the plugin comes from and where it is filed. Its maker is MakeBox AI. Its category is Claude settings. Its developer tier is Verified, a label that the marketplace defines in these words: "Verified plugins come from developers whose identity Anthropic has verified." As worded, that definition concerns the identity of the developer, so for this plugin it means that Anthropic has verified the identity of MakeBox AI.